**The `win` field for the reference variant**

`win` is an example of a comparative metric in a pairwise eval, where a judge compares a Claude app variant's output with the baseline's. The baseline is the reference variant, and its own rows need a value in this field as well. Write the neutral value there:

```
win = 0.5
```

Leaving the field out is not harmless: a primary metric that is missing on the reference variant breaks the report.